**`scope`, `created_at` and `expires_at` in file metadata**

`scope` is a nested object in the example response of the Claude API's beta Get File Metadata endpoint (`GET /v1/files/{file_id}`). It holds two keys: an `id`, and a `type` whose example value is `"session"`. The same response gives `created_at` and `expires_at` as timestamp strings with fractional seconds and a trailing `Z`. The relevant fields look like this:

```json
{
  "created_at": "2025-04-15T18:37:24.100435Z",
  "expires_at": "2025-05-15T18:37:24.100435Z",
  "scope": {
    "id": "id",
    "type": "session"
  }
}
```